After several acquisitions, a self-storage company owns four codebases that call Claude: a C# front-desk app, a Go gate-alert service, a PHP booking site and a Ruby tenant portal. The platform lead wants each to send requests through its own in-house networking layer.

Three of the four can do so, because the Anthropic SDK accepts a replacement HTTP client when the SDK client is created. The front-desk app sets `HttpClient` in C#. The gate-alert service passes `option.WithHTTPClient()` in Go. The booking site uses this PHP option, where `$httpClient` is its own client:

```php
requestOptions: ['transporter' => $httpClient]
```

The tenant portal is the exception, since the Ruby SDK does not offer this replacement. In Ruby, `Anthropic::Client.new` takes a `proxy` option, so the lead's plan needs a separate entry for the portal built around that option.